**Timeline of one asynchronous Claude API call in the Anthropic Java SDK**

This trace follows a single request on a client with default settings. `client` is an `AnthropicClient` and `params` is a `MessageCreateParams`.

```java
CompletableFuture<Message> message = client.async().messages().create(params);
CompletableFuture<Integer> blocks = message.thenApply(m -> m.content().size());
```

**Moment 1: the call is made.** Without `async()` the client would be synchronous. With it, the caller receives a future. The request is started by the client's completion executor, a set of up to 64 threads by default. If all 64 are occupied, the submitting thread does the work itself, which can block the caller.

**Moment 2: the request is in flight.** The application may cancel `message`. On Java 9 or later, doing so aborts the HTTP request and ends any retries.

**Moment 3: the response arrives.** The completion executor processes it. Under saturation the work again runs on the thread that submits it, and that can tie up one of the HTTP client's threads.

**Moment 4: callbacks fire.** The `thenApply` function was attached before completion, so the completion executor runs it. Had the code used `thenApplyAsync`, or another method with the `Async` suffix, the completion executor would not be involved.

**Moment 5: a late callback.** Anything chained onto `message` after it has completed runs on whichever thread adds it.

**Moment 6: shutdown.** The client should be closed only after its async calls have finished. Closing it earlier can make a call fail with `RejectedExecutionException`.

Async streams deviate from this trace in one respect: their handlers run on a different executor, the `streamHandlerExecutor`.